**`stallMs` on an `agent()` call**

`stallMs` gives one agent in a Claude Code dynamic workflow script (JavaScript) more time to produce output before the stall window ends. The stall window is how long Claude Code waits for output before ending an attempt. Pass the value in milliseconds; this call allows 30 minutes:

```javascript
agent(prompt, { stallMs: 1800000 })
```

To extend the time for every agent, set `CLAUDE_ASYNC_AGENT_STALL_TIMEOUT_MS`, which also applies to subagents outside workflows.